Kenji is a product manager leaving his company on Friday. His launch planning lives in a Claude project with private visibility, and his successor, Alma, will need it. He assumes it will pass to the team when he goes.

It won't. Once a user is removed from a Claude Team or Enterprise organization, other members can't access that user's private projects. Kenji has to adjust the project's permissions himself before he leaves, in one of two ways: let everyone in the organization edit it, or invite specific users such as Alma and grant them "Can edit" permissions. One exception applies: in the new version of projects (beta), projects stay with the removed user's account and other members can't open them.